**Q: How do I know a Tres Finance ERP rule set is complete and isn't leaving transactions half-mapped?**

The tres-erp-rule-suggestions skill in the TRES Finance plugin calls this full coverage and defines it per transaction. Every transaction should hit at least:

- one inventory rule, either asset-specific or a catch-all
- one income or expense rule
- a fee rule
- a gain/loss rule

One transaction can satisfy these through several rules, because the Tres rule engine lets a transaction match multiple rules and accumulates the accounts they set. The income/expense requirement is an either/or, so a transaction needs one of the two rather than both.